**`COMPOSE_PROJECT_NAME` and its companions**

`COMPOSE_PROJECT_NAME` must be exported if your self-hosted Claude Managed Agents stack has a custom project name and you're replacing the sample server API key. The same terminal needs three Anthropic variables cleared, or Compose passes them to the server, which uses them for model calls. With extra Compose files, `COMPOSE_FILE` lists every one, including `docker-compose.yml` and any `docker-compose.override.yml`.

```bash
unset ANTHROPIC_BASE_URL ANTHROPIC_API_KEY ANTHROPIC_AUTH_TOKEN
export COMPOSE_FILE=docker-compose.yml:docker-compose.egress.yml
```